Tomasz has inherited a Windows meeting bot that is pinned to an old library release. His manager wants it to pull live frames while joining as an ordinary guest, and he needs to know whether an upgrade comes first.

The Zoom plugin for Claude lists minimum Zoom Meeting SDK versions in its Windows raw video capture guide. Raw recording and raw streaming are the SDK's two ways of accessing raw meeting data, and each capability has its own floor:

- Raw recording needs SDK 5.9.0+.
- Raw streaming by the host needs SDK 5.11.0+.
- Raw streaming by a non-host needs SDK 5.12.8+.
- Requesting local recording permission needs SDK 5.13.5+.

For a guest bot, Tomasz needs 5.12.8 or later to stream raw data as a non-host, and 5.13.5 or later if the bot is to request local recording permission.